**Getting a tool into coworkers' chats**

A data engineer at a furniture retailer wrote a tool that her merchandising colleagues would like to use. They work in claude.ai and the Claude mobile app, and one uses Cowork. Her current workaround is running their requests herself in Claude Code and pasting the answers back to them.

The fix is to host her MCP server, the program that gives Claude callable tools, at a public HTTPS URL. Her colleagues then add that URL as a connector, which is how an MCP server appears to people who use Claude. Hosting is required on claude.ai, in the Claude desktop and mobile apps, and in Cowork because Claude connects to URL-added connectors from Anthropic's infrastructure over the internet, where her `localhost` address means nothing. If her server has no sign-in yet, she should add authentication before real users connect.